`CMA_LIMITS__EVENT_STREAM_IDLE_TIMEOUT`, which corresponds to the key `limits.event_stream_idle_timeout`, faces the client side of a self-hosted Claude Managed Agents server. The server closes a client's event stream once it has gone that long with no event. The default is `10m`, and zero isn't accepted because the value must be greater than zero. A similarly named key, `limits.stream_idle_timeout`, watches something else: a model call's response that has stopped delivering anything.